**Self-check quiz: which Claude Code events accept which hook types?**

Each Claude Code hook has one of five types: `command`, `http`, `mcp_tool`, `prompt` (an LLM evaluates whether to allow or block), or `agent` (an agentic verifier with tool access). Answer each question before reading on.

**1. Can an agent hook run on `TaskCompleted`?**
Yes. `TaskCompleted` supports all five types, as do `PermissionDenied`, `PostToolBatch`, `PostToolUse`, `PostToolUseFailure`, `PreToolUse`, `Stop`, `SubagentStop`, `TaskCreated`, `TeammateIdle`, `UserPromptExpansion`, and `UserPromptSubmit`.

**2. `SubagentStop` takes prompt hooks. Does `SubagentStart`?**
No. `SubagentStart` supports `command`, `http`, and `mcp_tool` hooks but neither `prompt` nor `agent`. Similar names can mislead in the same way for `Stop`, which takes all five types, and `StopFailure`, which takes only those three.

**3. Which other events share that three-type limit?**
Besides `SubagentStart` and `StopFailure`, they are `ConfigChange`, `CwdChanged`, `DirectoryAdded`, `Elicitation`, `ElicitationResult`, `FileChanged`, `InstructionsLoaded`, `Interrupt`, `MessageDisplay`, `Notification`, `PostCompact`, `PostModelSwitch`, `PreCompact`, `PreModelSwitch`, `PreSkillShellCommand`, `SessionEnd`, `WorktreeCreate`, and `WorktreeRemove`.

**4. A team wants an HTTP hook at both ends of a session. Is that supported?**
Only at the end. `SessionEnd` accepts `http` hooks, whereas `SessionStart` is limited to `command` and `mcp_tool`.

**5. Which event supports a single hook type?**
`Setup` does. It supports `command` hooks only, so even an MCP tool hook, which `SessionStart` allows, is unavailable there.